**My browser has a global privacy control setting. Does Anthropic treat that as a valid way to manage my data on its websites?**

Yes. Turning on global privacy controls in your browser is one of three ways Anthropic gives you to control how and when your personal data is shared or used. The two alternatives are clicking "Terms and policies > Privacy choices" in the anthropic.com footer, and clicking "Settings > Help > Your privacy choices" in the claude.ai overflow menu. One limit applies: cookies that Anthropic classes as necessary, meaning those that provide basic functionality such as authentication, site preferences or security, cannot be refused.